# Four mistakes to avoid when rewriting the orchestration agent loop

Developers who rebuild Anthropic's orchestration mode example (Claude API, Python SDK, `claude-opus-5-6`) can lose behavior that the original handles on purpose. The mode is a session switch granting standing consent for subagent fan-out.

**Editing `system` to announce the mode.** The original leaves `SYSTEM_PROMPT` untouched all session so the prompt cache survives a switch. Mode changes go into `messages` as `{"role": "system", "content": ...}` items, called mid-conversation system messages, on models and platforms that support them.

**Putting the notice before the user's text.** The placement rule says that a system message follows a user turn. Append the user message, then extend with `self._due_system_messages()`; cached bytes ahead of the notice stay as they were.

**Treating every stop other than `tool_use` as final.** The original logic, which runs after the assistant content is appended, has three paths:

```python
if response.stop_reason == "pause_turn":
    continue
calls = any(block.type == "tool_use" for block in response.content)
if response.stop_reason not in ("tool_use", "max_tokens") or not calls:
    text = "".join(
        block.text for block in response.content if block.type == "text"
    )
    return text
```

A pause re-sends the conversation. A `tool_use` or `max_tokens` stop that contains a call proceeds to tool handling, and every other case returns the joined text. The loop is bounded by `MAX_MAIN_TURNS`, after which it returns "(hit the main loop turn limit before finishing)".

**Skipping results for calls that never ran.** Each `tool_use` block receives a `tool_result` with its `tool_use_id`, collected in one user message. After a `max_tokens` stop the content is "cut off at max_tokens, so not run". A name the loop does not recognize gets `unknown tool: <name>`. Both set `is_error` to true.